Orshot is a plugin listed in the Claude marketplace. Working from Orshot templates, it makes five kinds of output: videos, social posts, carousels, ads and PDFs. Its job does not stop at producing the file, because the plugin also posts and schedules what it makes. The Orshot listing can be found at https://claude.com/marketplace/plugins/orshot.